**Users on Claude Desktop 3P can't add remote MCP servers in settings, so I can assume none will appear unless I add them as admin, right?**

That assumption doesn't hold. It's correct that users of Claude Desktop on third-party (3P) can't add remote MCP servers from the app's settings, and they can't install desktop extension files (`.mcpb`) either. Two other paths remain. A plugin that a user installs can still include remote MCP servers. A Code session can also load servers that the user defines in Claude Code's own configuration: `~/.claude.json`, a project's `.mcp.json`, or the `claude mcp add` command. Account for both when you work out which servers can show up for your users.